**`SKILL.md` as the marker of a skill directory**

`SKILL.md` is the file name that an agent looks for during Agent Skills discovery. Within each skills directory, the agent searches for subdirectories that contain a file with exactly that name. Of the three paths below, the first two are discovered. The third is ignored, because a loose file is not a skill directory.

```
~/.agents/skills/pdf-processing/SKILL.md
~/.agents/skills/data-analysis/SKILL.md
~/.agents/skills/README.md
```